An unexplained number in a bundled script is a defect by the standards for effective Agent Skills, which ask that all values be justified. The same review looks at whether the script passes its problems back to Claude instead of solving them, whether its error handling is explicit and helpful, and whether its documentation is clear. The checklist's name for values that appear without any justification is "voodoo constants," and a Skill's scripts should have none.